**Two skills with the same name**

Suppose a local skill and a skill from a Model Context Protocol (MCP) server share a name, or two skills from one origin do. Neither should vanish from the host application's list. The host instead adjusts how the names are displayed so they can be told apart, and loading proceeds exactly as it would without the clash. This works because the registry is indexed by skill identity, the pairing of origin and `SKILL.md` URI, and never by name. The approach appears in the illustrative host sketch of SEP-2640, the MCP Skills Extension created 2026-04-23.